**New to Argo CD. Where do my `values.yaml` settings for the Claude Enterprise MCP tunnel chart go? A colleague gave me the values from another install to start from.**

Put them under `helm.valuesObject` inside the Application's `source` block. Check the borrowed values for `setup.skip: true`. If it's there, set it to `false` for this install sync, and then sync. On Argo CD 3.1 or later, the layout is:

```yaml
source:
  repoURL: oci://us-docker.pkg.dev/anthropic-public-registry/charts/tunnel
  path: .
  targetRevision: <chart-digest>
  helm:
    valuesObject:
      setup:
        skip: false
```

The rest of your values go beside `setup`. If you supply your own certificate authority through the **Your own CA** option, change `setup.skip` to `true` after the first sync and sync again.